In a Claude API stream, `message_delta` delivers updates about the message overall. It contains the `stop_reason`, the field that says why the response ended, along with usage information, which makes it the event for tracking token usage. It is easy to confuse with `content_block_delta`, which carries incremental content for each token or chunk. With the Python SDK helper `client.messages.stream()`, the SDK assembles usage into the message returned by `stream.get_final_message()`, so code using that helper should read usage there.